Technicians at an elevator service firm want to type "List my open tickets" into a chat box and get their jobs back. The ticket tools already run on an MCP server, a remote tool service at a URL, and the firm's Go developer wants one complete request to copy.

Claude Platform's MCP connector, which is in beta, fits this. The Go SDK request below uses `claude-opus-5-6`, enables the beta, defines the server, and turns on only `search_tickets`.

```go
response, err := client.Beta.Messages.New(ctx, anthropic.BetaMessageNewParams{
    Model:     "claude-opus-5-6",
    MaxTokens: 16000,
    Betas:     []anthropic.AnthropicBeta{anthropic.AnthropicBetaMCPClient2025_11_20},
    MCPServers: []anthropic.BetaRequestMCPServerURLDefinitionParam{
        {URL: "https://mcp.example.com/mcp", Name: "my-server"},
    },
    Tools: []anthropic.BetaToolUnionParam{
        {OfMCPToolset: &anthropic.BetaMCPToolsetParam{
            MCPServerName: "my-server",
            DefaultConfig: anthropic.BetaMCPToolDefaultConfigParam{Enabled: anthropic.Bool(false)},
            Configs:       map[string]anthropic.BetaMCPToolConfigParam{"search_tickets": {Enabled: anthropic.Bool(true)}},
        }},
    },
    Messages: []anthropic.BetaMessageParam{
        anthropic.NewBetaUserMessage(anthropic.NewBetaTextBlock("List my open tickets")),
    },
})
```

`MCPServers` and the toolset are both required, and `my-server` must appear in each.